**Checking that a Claude Code settings file is in use**

To confirm that Claude Code picked up a settings file, look for that file's label among the active settings sources. Your personal file `~/.claude/settings.json` corresponds to `User settings`, and `.claude/settings.local.json` corresponds to `Project local settings`. Empty files are left off the list, so a file with no content will not show up. The list is the `Setting sources` line on the **Status** tab, which opens when you type `/status` in a Claude Code session.